Because Apple owns the `LanguageModelSession` type, the beta Claude for Foundation Models Swift package (for the OS 27 betas) does not configure Anthropic-run tools such as web search there. A developer who wants the server-tool set to vary by conversation constructs several `ClaudeLanguageModel` instances and passes the right one to each session. The setting that differs between them is `serverTools`:

```swift
let analysis = ClaudeLanguageModel(name: .sonnet5, auth: auth, serverTools: [.codeExecution])
let research = ClaudeLanguageModel(name: .sonnet5, auth: auth, serverTools: [.webSearch(maxUses: 5), .codeExecution])
```